**The animation render takes longer than the cache lasts**

At an animation studio, a shot-review assistant starts a render and then pauses until the frames are done. When the frames finally come back, the large cached prompt of style guides is gone.

The render is an async tool call on the Claude Messages API, and Claude paused by calling the wait tool. A wait that outlasts the prompt cache's lifetime loses the cache.

The remedy is to send the previous request again before the cache expires, with this setting:

```
max_tokens: 0
```

"Previous request" has a precise meaning here: it is the request that Claude answered with the wait call. The studio's app stores that request, notes when the wait began, and resends it ahead of expiry. Some requests can't use `max_tokens: 0`, so the developer first confirms that this one is allowed under the rules for pre-warming the cache.